Owen, who manages access for a fintech startup's engineering group, sees that a deployment bot has its own explicit membership entry in the default workspace of the company's Anthropic organization. He assumes that deleting the entry will put the bot outside that workspace entirely.

The Claude API's Delete Service Account Workspace Member endpoint behaves differently for the default workspace. When Owen calls `DELETE /v1/organizations/workspaces/{workspace_id}/service_accounts/{service_account_id}` on an explicit default-workspace row, using an `org:admin`-scoped OAuth access token, the service account reverts to the implicit `workspace_user` membership. The explicit row goes away, but the account remains a member.

Calling the endpoint again won't finish the job. The second DELETE would target the implicit membership, which returns 200 as a no-op while that membership persists.